Tomás teaches at a language school and built a homework-feedback tool on the Claude API in his spare time. Two neighboring schools want to start using it, and he worries that many more students at once will exceed what his account allows. He would like more headroom before they join.

The place to ask is the Claude Console, where Claude API customers can request higher rate limits. There is a condition: the request is open only once the customer is using at least 50% of their current limits. If Tomás uses about a fifth of his limits today, he cannot ask yet. When his usage reaches half or more, he can make the request there. A deposit or purchase would not move him up a usage tier in the meantime, since tiers are assigned automatically.